While reviewing a pull request, an open-source maintainer sees that the file pinning dependency versions was changed by hand, and installs now misbehave. She wants to rule out that kind of direct change in Claude Code sessions.

The claude-automation-recommender skill in the claude-code-setup plugin has a protection pattern for it: a PreToolUse hook that blocks direct edits to lock files. A hook runs a command automatically in response to a Claude Code event. The skill's reason is that "Lock files should only change via package manager."

It detects the JS lock files `package-lock.json`, `yarn.lock` and `pnpm-lock.yaml`, and the other lock files `Cargo.lock`, `poetry.lock` and `Pipfile.lock`. Her project has `pnpm-lock.yaml`, so it matches. The hook configuration goes in `.claude/settings.json`, and dependency updates go through the package manager.